**Skill scanning on the Claude Enterprise plan**

Skill scanning checks skills, the packages that give Claude specialized knowledge and workflows, for malicious content. It applies on the Enterprise plan when your organization has turned it on. Each third-party skill that you upload or edit is checked before it can run, and most scans finish in about one to two minutes. If a skill is blocked, you can't use it until you fix what was flagged and upload it again.